A business lead at a logistics company is impatient. His AI tool organizes the issues in a new feature well, yet it keeps sending him to a lawyer before the final step, and he suspects this is just legal boilerplate.

The cold-start-interview skill of the product-legal plugin, in Anthropic's anthropics/claude-for-legal repository, answers that suspicion in the message it gives non-lawyer users: "This isn't a disclaimer." It describes the behavior as the plugin knowing the difference between what it is good at, namely research, organization and structure, and licensed legal judgment about the user's specific situation, which a tool can't give. The skill adds a cost argument: "A few hours of a lawyer's time at the right moment is usually cheaper than the mistake." For him, that means using the plugin's research and brief, then taking the decision to an attorney.